Secure infrastructure, state management and permissioning used to consume development cycles for anyone building agents, according to Anthropic. So did a recurring chore: each model upgrade meant reworking the agent loops. Anthropic laid out this list when describing a session at Code w/ Claude 2026, and said that developers now have the whole layer handled for them by Managed Agents, which is part of the Claude Platform.